"Approve all" is the button a school librarian asked for. Her acquisitions agent often proposes several book orders together, and the developer's draft sent a single approval for the most recent one.

With Claude Managed Agents, each pending call needs its own answer. The client sends one `user.tool_confirmation` for every tool-use event (`agent.tool_use`, `agent.mcp_tool_use` or `agent.custom_tool_use`) that has `evaluated_permission === 'ask'`. Each confirmation names its call through `tool_use_id`, set to that event's `id`. The button can stay, as long as it loops over the events the app has collected in its own `pending` list. In TypeScript:

```ts
for (const event of pending) {
  await client.beta.sessions.events.send(session.id, {
    events: [{
      type: 'user.tool_confirmation',
      tool_use_id: event.id,
      result: 'allow',
    }],
  })
}
```

Because answers are per call, she can also allow some orders and deny others.